# Three Lists Compared: Principles, Output Checklist and Review Questions

The comps-analysis skill in Anthropic's financial-services GitHub repository, which instructs Claude on building spreadsheets that compare peer companies ("comps"), closes with three lists that do different jobs.

| List | When it applies | Form |
|---|---|---|
| Key principles | As a summary of the whole method | Seven short rules |
| Output checklist | Before a comp analysis is delivered | Items to verify |
| Review questions | After a comp analysis is completed | Five questions |

**The principles state preferences.** They say that structure drives insight, less is more, metrics should be chosen for the question, statistics show patterns, transparency beats complexity, comparability is king, and choices should be documented.

**The checklist sets concrete tests.** The principle on statistics argues that medians and quartiles tell more than an average. The matching checklist item demands at least 5 statistics: Max, 75th percentile, Median, 25th percentile and Min. Other items cover labeling and errors. Units must be clearly marked as millions or billions, and the "As of [Date]" stamp must be current. Sanity checks must pass, meaning logical margins and reasonable multiples, and a formula audit must turn up no #DIV/0!, #REF! or #N/A.

**The review questions are reflective.** They look back at finished work and ask whether the statistics produced unexpected insights, whether gaps in the data limited the analysis, and whether stakeholders requested metrics that had been left out. The remaining two compare the time the work took with the time it should take, and ask what would make it more useful next time.